A build engineer named Tomasz adds a deployment step that calls a Model Context Protocol (MCP) server from a CI/CD pipeline. He has a client ID and secret, and he expects machine login to switch on without any setup.

It will not, because MCP extensions are opt-in and never active by default. That rule covers the OAuth Client Credentials extension (`io.modelcontextprotocol/oauth-client-credentials`), which authenticates an application with no user present. Support also varies by client.

With the official MCP TypeScript SDK, Tomasz creates a provider and hands it to the transport:

```typescript
import {
  ClientCredentialsProvider,
  StreamableHTTPClientTransport,
} from "@modelcontextprotocol/client";

const provider = new ClientCredentialsProvider({
  clientId: "deploy-pipeline",
  clientSecret: "s3cr3t",
  expectedIssuer: "https://auth.example.com",
});

const transport = new StreamableHTTPClientTransport(
  new URL("https://mcp.example.com/mcp"),
  { authProvider: provider },
);
```

The SDK then acquires and refreshes tokens automatically, and `expectedIssuer` stops the credentials from being sent to any other authorization server.